**Anatomy of an eval commit**

When `/claude-api build-eval` finishes an eval for a Claude application and the developer chooses to commit it, three actions follow: the files are staged, the `.gitignore` lines are written, and the commit is made. Here is an example message for a flow named `recipe-tagger`, with an illustrative score:

```text
Add eval for recipe-tagger, baseline score 0.74
```

Both pieces of that message are expected: it names the flow and it names the baseline score.

**The staged files.** Under the recommended option, the commit holds the runner, the inputs, the grader and the directory `.claude/hillclimb/recipe-tagger/`, leaving out `traces/`. The alternative that includes transcripts is identical except that `traces/` is added.

**The ignore rule for transcripts.** The `traces/` directory stores the transcript of each case. In the recommended commit it is excluded with this `.gitignore` line:

```gitignore
**/traces/
```

Choose the transcript-inclusive option only if the transcripts count as evidence that should live in the repository.

**Its place in a longer job.** Sometimes eval building was not started directly. It can run as a sub-step of `/claude-api hillclimb`, `/claude-api cost-optimize`, `/claude-api latency-optimize` or `/claude-api migrate`. The decision about committing still gets settled in that case. Once it is done, work resumes in the workflow that asked for the eval, with no pointer to a further command.